The tenant Config page in Claude for Government was changed in release 2026.10.14.1 to require a decision from tenant admins. The first time an admin sets **Telemetry endpoint**, **Telemetry headers** or **Connectors**, the page makes the admin choose whether organizations may set their own value. **Connectors** did not offer this choice before that release.